**Where do metrics go when they have no per-row value?**

*I keep every deciding metric on my result rows when hill-climbing a Claude app's eval. But consistency between repeated runs isn't a property of one row. Do I just describe it in my write-up?*

A prose description isn't enough. Metrics that are aggregates by nature, such as inter-rep consistency (agreement among repeated runs) or anything else computed across cases, get a per-variant comparison table in `metrics.md`. That puts the comparison itself on the record, where someone else can verify it. The full report viewer, built by `build-report.mjs`, renders that table. The underlying rule is the same as for per-row metrics: a number that influences your pick must be recorded before you pick.